Document review time cut in half and higher development productivity from adopting Claude Code company-wide are results reported by one launch partner of the Claude Partner Network reseller program. The same company dated its regard for Claude's safety and performance to 2023 and said it would accelerate clients' business expansion through the program. These claims are those of Nomura Research Institute, known as NRI.